An engineer at a construction firm is connecting Claude to an older drawings archive. The archive rejects raw file bodies and accepts nothing but `multipart/form-data`, the format of a browser form.

The experimental MCP File Uploads and Downloads extension (`io.modelcontextprotocol/files`), which Claude uses for file transfers, covers this case. When the MCP server answers Claude's first tool call, it lists upload targets, each saying where one file goes. For form-only storage, the target uses the extension's `form` field, sets `method` to `"POST"`, and lists no `Content-Type` header. Anthropic's servers then send the file as `multipart/form-data`.

The form's fields can carry the authorization and the staging place, the temporary spot where the file waits, so the engineer doesn't have to put those in the URL. This option is for storage that takes only form uploads. The extension may change in breaking ways.